**As far as I know, the MCP tunnel Helm chart only authenticates with a Kubernetes ServiceAccount token, so our SPIFFE setup is out. Correct?**

No, that token is just the default. The chart projects a ServiceAccount token for the setup component, the Job that authenticates to the Tunnels API through Workload Identity Federation. You can supply an OIDC token from a different identity provider instead, such as SPIFFE, Vault, or a cloud-SDK sidecar:

1. Mount the token with `setup.extraVolumes` and `setup.extraVolumeMounts`.
2. Set `api.wif.tokenFile` to the mount path.

The chart then sets `ANTHROPIC_IDENTITY_TOKEN_FILE` to that path, which is where the setup component reads its token. This matters only with programmatic access, since the setup component doesn't run when `setup.enabled: false`. MCP tunnels on Claude Platform are in research preview.